**Retirement Timeline for Claude Haiku, Sonnet and Opus, with Suggested Replacements**

This timeline covers the Claude API, Claude Platform on AWS, Claude Models on Google Cloud (Anthropic managed) and Microsoft Foundry. Amazon Bedrock and Claude Models on Google Cloud (Google managed) set their own schedules. A retired model is no longer available, while a deprecated model is one that is retiring soon.

| Date | Model | Status | Move to |
|---|---|---|---|
| Oct 28, 2025 | Claude Sonnet 3.5 | Retired | `claude-sonnet-5-6` |
| Feb 19, 2026 | Claude Sonnet 3.7 | Retired | `claude-sonnet-5-6` |
| Feb 19, 2026 | Claude Haiku 3.5 | Retired | `claude-haiku-5-5` |
| Apr 20, 2026 | Claude Haiku 3 | Retired | `claude-haiku-5-5` |
| Jun 15, 2026 | Claude Sonnet 4 (4.0) | Retired | `claude-sonnet-5-6` |
| Jun 15, 2026 | Claude Opus 4 (4.0) | Retired | `claude-opus-5-6` |
| Aug 5, 2026 | Claude Opus 4.1 | Retired | `claude-opus-5-6` |
| Nov 30, 2026 | Claude Sonnet 4.5 | Retired | `claude-sonnet-5-6` |
| Jan 22, 2027 | Claude Opus 4.5 | Deprecated, retires on this date | `claude-opus-5-6` |

Read down the last column and only three targets appear, one per family. Old Haiku models go to Claude Haiku 5.5, old Sonnet models go to Claude Sonnet 5.6, and the retired or deprecated Opus 4.x models go to Claude Opus 5.6.

Two rows need extra care. The retirement of Claude Sonnet 4.5 applies to Anthropic-operated platforms, and Amazon Bedrock's `bedrock-runtime` still serves that model. Claude Opus 4.5, whose ID is `claude-opus-4-5`, is the only entry here that is deprecated rather than retired, so code that uses it should move to `claude-opus-5-6` before 2027-01-22.